**Why the iOS version matters more than the browser**

Installing Chrome or Firefox on an iPhone or iPad does not change the underlying engine, because all browsers on iOS/iPadOS run on WebKit. Capabilities therefore follow the operating system. SharedArrayBuffer support starts at iOS 15.2, 720p in landscape mode and WakeLock start at iOS 16.4, and WebRTC performance is improved from iOS 17. These thresholds apply to the Zoom Meeting SDK for Web and are given in the browser support reference of the Zoom plugin, a partner-built Claude plugin in anthropics/knowledge-work-plugins.